Jonas writes an internal reading assistant for a design studio. Colleagues paste links to articles and ask for a summary, and so far his code downloads each page with its own script and stuffs the text into the prompt.

The Claude API's web fetch tool covers this job. In the beta Messages endpoint (`POST /v1/messages`), the version `web_fetch_20250910` is defined with two fields:

```json
{"type": "web_fetch_20250910", "name": "web_fetch"}
```

The name `web_fetch` is how the model calls the tool and how it appears in `tool_use` blocks. Everything else is optional: `allowed_callers`, `allowed_domains`, `blocked_domains`, `cache_control`, `citations`, `defer_loading`, `max_content_tokens`, `max_uses`, `strict` and `url_sources`. Jonas can start with the two-field definition, then add `max_content_tokens` to limit how much page text enters the context, or `allowed_domains` to list the domains that may be fetched from.